**Q: Two failing transcripts from our Claude-powered app's eval look alike to me: both answers lack a needed fact. Same fix for both?**

A: Not necessarily. Before editing, check whether the fact exists in the artifact you're tuning. In an eval hill-climb with `/claude-api hillclimb`, that check separates two buckets. If the fact was never available and the transcript shows guessing or searching for it, you have an artifact gap, and writing the content is the right fix. That is the case the loop is built for. If the fact is already in the artifact but wasn't reached in that transcript, the failure is structural. More of the same unreached content won't help there, so reorganize: consolidate duplicates, split an oversized file, or fix the routing.